`ZOOM_CLIENT_ID` and `ZOOM_CLIENT_SECRET` are two common `.env` keys listed in the environment variables hub of the Zoom plugin for Claude, a cross-product reference file in anthropics/knowledge-work-plugins. The hub gives the same typical products for both: OAuth, REST API, Team Chat, WebSockets, RTMS (in OAuth mode) and Contact Center APIs. Each value is found in the same place, by following Zoom Marketplace -> your app -> App Credentials.